`GET /api/meetings/:meetingId` is the fetch-and-track route in the meeting dashboard example of the Zoom plugin for Claude (`anthropics/knowledge-work-plugins`). After retrieving the meeting's details from Zoom, it stores them in the `meetings` Map with empty `participants` and `events` arrays and `tracking_status: 'active'`, ready for webhook events to update. If the lookup fails, the route replies with the upstream error's HTTP status, or 500 when the error has none.

```javascript
meetings.set(meetingId, {
  ...details,
  participants: [],
  events: [],
  tracking_status: 'active'
});
```

```javascript
res.status(error.response?.status || 500).json({
  success: false,
  error: error.message
});
```